When a single setting in the employment practice profile needs updating, such as an escalation contact, the risk posture or the jurisdictional footprint, a user of the Employment Legal plugin for Claude does not have to repeat the entire cold-start interview used for setup. A guided skill exists for changing one thing at a time, and the plugin's marketplace listing names it `customize`.